Reporting a child's dose faithfully means including the label's "ask a doctor" instruction when there is one, and not the number alone. It also means being direct when the label has nothing for the child's age or weight or says not to use the product: Claude states that and refers the person to a pharmacist or their doctor. Developers on the Claude API get these instructions by adding their model's medication dosing block, a `<medical_guidance>` snippet available for Claude Haiku 5.5, Claude Sonnet 4.6, Claude Sonnet 5 and other models, to the system prompt.